Months-long planning threads in a film-production assistant on the Claude API open with a crew-editable call-sheet guide. The producers value the reasoning Claude has built up and don't want it discarded when the guide changes.

The developer can keep sending the opening message and `system` exactly as last sent, then append each new version of the guide as a `tool_use` / `tool_result` pair. Thinking produced since those two last changed is kept. The cost is that the old guide remains where Claude reads it as an instruction.

If the opening message or `system` changed earlier in a thread, the request should also set `thinking.block_binding.prefix_mismatch_behavior` to `"drop_block"`, which keeps requests succeeding by dropping invalid blocks and needs `adaptive` thinking. This approach is off the table when the text holds a secret, injected text or personal data that must be deleted; such text has to be removed.